**Timeline of one run of the claude-cookbooks review-issue command**

The `review-issue` command in Anthropic's `anthropics/claude-cookbooks` repository takes Claude through eight steps to review a GitHub issue and draft a reply.

**Step 1, gather issue context.** Claude retrieves the issue and its comments.

**Step 2, classify the issue.** Six types are available. Spam/Noise covers gibberish, test posts, off-topic content and malicious intent. A Bug Report concerns broken code, links or incorrect information in cookbooks. A Cookbook Proposal suggests new content or significant additions. A Question asks about usage or API behavior, or seeks clarification. A Community Resource shares an external project or resource. A Duplicate already exists or has been addressed.

**Step 3, check for related context.** This applies when the issue names particular files or notebooks. Claude reads them, tests whether the complaint holds (for instance, whether a reported broken link is really there), and looks for related issues or pull requests.

**Step 4, draft a response.** Guidelines vary by type. A proposal is judged on direct focus on Claude API/SDK capabilities, on practicality with clear educational value, and on differentiation from existing content. A question gets a direct answer when possible, a link to https://docs.claude.com, relevant cookbook examples if any apply, and a suggestion to continue on Discord at https://anthropic.com/discord. Questions that involve API bugs are sent to the appropriate reporting channel.

**Step 5, suggest labels.** Claude recommends labels that match the type.

**Step 6, present the review.** The user sees Claude's findings and draft.

**Step 7, get user approval.** Claude asks what may be posted, labeled or closed.

**Step 8, take action.** This step happens only if the user approved it.